The editing workflow in Anthropic's docx skill unpacks a Word file, merges its runs, edits `word/document.xml` in place and zips the result:

```bash
python3 -c "import sys,zipfile; zipfile.ZipFile(sys.argv[1]).extractall('unpacked')" doc.docx
python scripts/merge_runs.py unpacked/
(cd unpacked && rm -f ../out.docx && zip -XrDy ../out.docx .)
```

The XML edit happens between the second and third commands, with no reformatting or pretty-printing. Python's `zipfile` is used rather than `unzip`, which restores symlinks, because a docx from external parties is untrusted. A legacy `.doc` file must first be converted with `python scripts/office/soffice.py --headless --convert-to docx file.doc`.